The Claude Cookbook provides replicable code samples and implementations for developers who work with Claude. Its address is https://platform.claude.com/cookbook. It is one of the learning resources for Claude Platform, and its focus is code: samples and implementations that a developer can reproduce when building with Claude.